**Q: I just installed Claude Code and I'm nervous. What does the mode called "default" let it do to my repo?**

In the **default** permission mode, Claude Code asks you before it makes a risky edit or runs a risky command. A permission mode is the setting that controls how much Claude may do without checking with you, and default is one of the three most used ones.

If you want tighter control, **plan** mode has Claude propose its changes and wait for your approval before anything changes. For fewer interruptions, **acceptEdits** lets file edits and common filesystem commands through without asking. Press **Shift+Tab** to cycle between the modes.